**Q: The API disabled our Anthropic telemetry destination, and my instinct is to run `terraform apply -replace` and move on. Any reason not to?**

There is a risk. According to the Anthropic Terraform provider's documentation for `anthropic_beta_telemetry_destination`, `terraform apply -replace` does give you an enabled destination, but it deletes the old one first. If the API then refuses the new destination, export stops.

The documented way to enable an OpenTelemetry destination again after the API disables it is to use the Console or the API. Terraform does not change a destination's `state`, the attribute that shows whether the destination receives deliveries. Before acting, you can read `state.disabled.reason` from the data source to see why the API disabled it.